Developers whose aim is to connect Claude to an API, such as one their team built, are the intended audience of a Claude Academy course. It is the course on building an MCP server, at academy.claude.com/courses/build-an-mcp-server. MCP, short for Model Context Protocol, is the open-source standard that such a server follows.